Model support for fine-grained tool streaming, the Claude API's unbuffered delivery of tool input, by family:

- Fable: `claude-fable-5-2`, `claude-fable-5-1`, `claude-fable-5`
- Mythos: `claude-mythos-5-2`, `claude-mythos-5-1`, `claude-mythos-5`, `claude-mythos-preview`
- Opus: `claude-opus-5-6`, `claude-opus-5-5`, `claude-opus-5`, `claude-opus-4-8`, `claude-opus-4-7`, `claude-opus-4-6`, `claude-opus-4-5-20251101`
- Sonnet: `claude-sonnet-5-6`, `claude-sonnet-5-5`, `claude-sonnet-5`, `claude-sonnet-4-6`
- Haiku: `claude-haiku-5-5`, `claude-haiku-4-5-20251001`

The feature is turned on per tool with `eager_input_streaming`.